**How JAKALA selected a reasoning model, step by step**

When the Milan-based data and AI company JAKALA needed a reasoning core for its AI Factory delivery model, it compared leading frontier models in the way outlined here. Anthropic's case study of JAKALA reports the process without naming the model versions that were tested, and the findings are JAKALA's own.

1. **Assemble representative workloads.** JAKALA used three kinds: documents and prompts running up to 200,000 tokens, multi-step agents that had to call JAKALA's internal APIs, and synthesis work in which tone, factual accuracy, and auditability all had to be right at once.

2. **Fix the grading criteria.** Each candidate was scored on factual reliability, instruction-following across long agentic chains, latency and cost per task, and "safe failure." The team used that last term for whether a model would admit uncertainty instead of fabricating an answer.

3. **Give every model the same real assignment.** Several frontier models were asked to handle a full week's media-performance analysis for a luxury cruise client, end to end, with tool calls into JAKALA's geo-intelligence engine. Claude's output was the only one that JAKALA's senior strategy directors passed without revisions. Amedeo Guffanti, Global Managing Director of the Activation Business Line, recalled: "We were no longer talking about a generative tool. We were talking about a colleague."

4. **Weigh the deciding factors.** Three tipped the choice toward Claude. In JAKALA's assessment it reasoned well over long, messy inputs typical of real client data, it behaved markedly more consistently in multi-step, tool-calling workflows, and its safety and steerability posture met the bar that regulated clients set.